# Reading a user's card in Claude for Government

Each person in a Claude for Government organization has a card on the **Users** page of the organization admin portal. This reference explains what an owner sees on it.

**Role dropdown.** It holds the person's role: User, Owner or Primary Owner. The value describes admin portal powers only and reveals nothing about which Claude models the person can use.

**Seat tier dropdown.** It holds the seat tier, which controls model access and usage. Three labels need explaining:

- **Unassigned** means the user has no model access, although the account and any admin access remain.
- **(at capacity)** after a tier's name means that no seats remain on it, so it can't be chosen.
- **No seats in this organization** heads a group of tiers that can't be chosen until the organization is given seats on them.

**Usage bars.** Every seat tier caps each user's spend over two periods, with a 5-hour limit and a 7-day limit. The bars display how much of each is currently consumed, and hovering over them reveals the reset time for each limit. One exhausted limit is enough to block the user: after either is reached, further requests are refused until that same limit resets.

**The … menu.** It contains actions for the account, among them **Sign out everywhere** and, while the **Let organizations manage their own seat tiers** setting is on, **Reset usage limits**. Limits for users on Anthropic-managed tiers can't be reset.